Accuracy, traceability and quality are the three standards that a life sciences AI company says it can hold at the highest level while bringing the most advanced AI capabilities into life sciences operations. What makes the combination possible, in its chief executive's account, is partnering with Anthropic. That executive is Fatima Sabar, CEO and Founder of Bluenote, which uses Claude to build AI agents for regulatory, documentation, manufacturing and supply chain work. Her remark appears in the customer case study that Anthropic published about Bluenote.